A bike share operator keeps trips in a SQL database and wants Claude to compare stations by running several queries in one script. The developer, working in the Anthropic Python SDK, needs to know what the request looks like.

Programmatic tool calling lets Claude call custom tools from code in a code execution container. Two entries go in `tools`: the code execution tool (version `code_execution_20260120` or later) and the custom tool, marked with `allowed_callers`.

```python
client = anthropic.Anthropic()

response = client.messages.create(
    model="claude-opus-5-6",
    max_tokens=4096,
    messages=[{"role": "user", "content": "Which of our three busiest stations had the most trips?"}],
    tools=[
        {"type": "code_execution_20260120", "name": "code_execution"},
        {
            "name": "query_database",
            "description": "Execute a SQL query against the trips database. Returns a list of rows as JSON objects.",
            "input_schema": {
                "type": "object",
                "properties": {"sql": {"type": "string", "description": "SQL query to execute"}},
                "required": ["sql"],
            },
            "allowed_callers": ["code_execution_20260120"],
        },
    ],
)
```

When Claude's script calls `query_database`, the response stops with `stop_reason: "tool_use"`, and the application has to send back the query result so the code can complete.